`extensions` is an optional field of `ServerCapabilities` in the Model Context Protocol (MCP) 2026-07-28 schema. It lists the optional MCP extensions that the server supports. Each key is an extension identifier, such as `io.modelcontextprotocol/tasks`, and each value is a settings object for that extension. An empty object indicates support with no settings. Keys MUST follow the `_meta` key naming rules, with a mandatory prefix.

```ts
extensions?: { [key: string]: JSONObject };
```